**Q: Suppose a client has five open estate tasks in the CRM and nothing shows movement on any of them. Can the brief just say "no updates" once at the bottom?**

It can't. In the CRM recap that opens the brief, the estate-and-tax-brief skill in Anthropic's Claude for Financial Advisors plugin requires every action item to carry its own status on its own line: done, not done, or no update since it was logged. One closing line is not enough, because the advisor reads the list item by item. Each status comes from the CRM record itself. An item the record doesn't show acted on is "no update since it was logged", and the skill forbids inferring "done" from a later note. It also forbids describing a meeting that the CRM doesn't record.